# The `anthropic_workspace` data source

The Anthropic Terraform provider, which is in public beta and installs from the address `anthropics/anthropic`, manages an Anthropic organization and its Claude Managed Agents resources as code. It includes a data source named `anthropic_workspace` that reads information about one Workspace.

The schema has a single input. `workspace_id`, a String holding the ID of the Workspace, is required, and everything else in the schema is read-only. There are ten read-only attributes: `archived_at`, `compartment_id`, `created_at`, `data_residency`, `display_color`, `external_key_id`, `id`, `name`, `tags` and `user_profile_id`. Of these, `id` and `name` are Strings that give the Workspace's ID and name, and `data_residency` is a nested object with attributes of its own.

Two attributes record the Workspace's history. `created_at` is an RFC 3339 datetime string for the moment the Workspace was created. `archived_at` uses the same format for the moment it was archived, and it is `null` for a Workspace that has not been archived.

Two more attributes describe how the Workspace is presented and labeled. `display_color` is a hex color code that represents the Workspace in the Anthropic Console. `tags` has the type Map of String and holds user-defined key-value pairs in which both keys and values are strings. One naming rule applies to tags: a key may not begin with `anthropic`.